# A conversation between two engineers about trimming and rerouting

Two engineers maintain a Claude API agent whose sessions began on Claude Opus 5 and now run on Claude Fable 5.1, replaying `thinking` blocks each turn.

**Ines:** We shortened an early message and the Claude Opus 5 thinking after it survived. Is trimming safe?

**Tomas:** Only for those blocks. The prefix check compares the conversation before a block with a record, and an older model's block gives Claude Fable 5.1 no record to compare. In a migrated session, the turns that can break are the ones Claude Fable 5.1 writes after the move.

**Ines:** And if we send a turn back to Claude Opus 5?

**Tomas:** It cannot read Claude Fable 5.1 blocks, and neither can Claude Fable 5. The API leaves them out of that call and does not bill them. As of 2026-09-03 the request succeeded with `prefix_mismatch_behavior` at `"error"` and at `"drop_block"`. Our `messages` array is left alone, so we still hold the blocks.

**Ines:** Then returning to Claude Fable 5.1 restores everything?

**Tomas:** Provided we leave the history intact. It was observed over four turns: the blocks from before the detour, the older model's block and the later ones were all read. Send that history to the older model again and only the Claude Fable 5.1 blocks fall out.

**Ines:** Claude Opus 5.5 might be a better detour.

**Tomas:** For this purpose it is still a downgrade. It reads Claude Opus 5, earlier Opus, Sonnet and Haiku models, Claude Sonnet 5.5 and Claude Haiku 5.5, but no Claude Fable or Claude Mythos model. Our Claude Opus 5 blocks would be read, and the rest would be `model_binding_mismatch` drops with a 200 in both modes.